A cost accountant checking a quote sees some machine hours marked differently from others and asks the estimator what was missing when they were worked out.

In the rfq-to-quote skill of Claude for Manufacturing, each gap leaves a label. Hours come from an hours ladder of routing, recorded actuals, geometry-derived and first principles, and from either a CAM path or a feature path. Without Fusion Manufacturing (CAM), hours come from the feature path only, and the label says so. Without the plant's own cutting data, the CAM path runs on library feeds, labelled `fusion_default`, at rung 4. Without routings and actuals, those tabs are named as missing and the ladder starts at rung 3.